A junior trader on his first week at a currency desk wants to check the carry on the Australian dollar against the US dollar, but he isn't sure what he has to type in.

With the `/analyze-fx-carry` command in the LSEG Financial Analytics Plugin (GitHub repository anthropics/financial-services), only the currency pair is required. Examples are USDJPY, EURUSD and AUDUSD. The target tenor, meaning the horizon of the forward being priced, is optional and defaults to 3M. The valuation date is also optional and defaults to today. The command's argument hint reads:

```
<currency pair e.g. USDJPY> [tenor e.g. 3M]
```

He can therefore run:

```
/analyze-fx-carry AUDUSD
```

and get a three-month analysis valued as of today. Writing `/analyze-fx-carry AUDUSD 3M` states the same tenor explicitly.